**Q: A cost checklist I inherited for our Claude API app puts "change model" at the very bottom. Why, when it seems like the biggest knob?**

The model sets the ceiling on how intelligent the system can be, so it comes after every lever that leaves that ceiling alone. Start with free wins such as prompt caching, input and output trimming, and batch processing. Tune effort and budgets next. Without an eval, a model swap is the riskiest change available.

A project that has an eval is the exception. It can run a cost hillclimb, testing one change at a time and keeping or reverting it, and explore model and effort together early. An eval can reveal that a stronger model at lower effort is actually cheaper, which stays invisible without one.